An empty `send()` call on the SDK thread helper resumes a response that stopped with `stop_reason: "pause_turn"` on a Claude API message thread (beta). The helper issues a continue request with an empty `messages` list, and if the API answers 404, it replays the conversation for you. The method is spelled `Send()` in Go and C# and `send_message()` in Ruby. In Python, with `thread` created by `client.beta.messages.thread`:

```python
reply = thread.send({"role": "user", "content": "Research this topic."})
if reply.stop_reason == "pause_turn":
    reply = thread.send()
```

Other steps apply if the request enables Resumable Messages (beta).